`acceptEdits` is a permission mode in the Claude Agent SDK. It approves file operations automatically, so Claude can change code without raising a prompt each time. Other tools keep their normal permission handling, including Bash commands that aren't filesystem operations. The mode suits work where you trust Claude's edits and want to iterate faster, such as a prototype or an isolated directory. In Python, set it on the options object:

```python
from claude_agent_sdk import ClaudeAgentOptions

options = ClaudeAgentOptions(permission_mode="acceptEdits")
```